Kenji deploys his mailbox MCP server as serverless functions that forget everything between invocations. He wants agents to learn about new mail, yet he can't keep connections open and would prefer not to keep a table of subscribers.

Poll delivery in the MCP Events extension fits this setup. As SEP-3415 (created 2026-10-05, for protocol revision `2026-07-28` and later) defines it, the client calls `events/poll` with the event name, the subscription arguments and a cursor, an opaque server-defined value that lets a client resume. There is no separate subscribe step: the first poll, sent with a `null` cursor, bootstraps the subscription.

The server holds no protocol-required state in this mode. Kenji lists `"delivery": ["poll"]` on his `email.received` event type in `events/list`, and clients start by polling it with a `null` cursor.